Context window overflow on the Claude API comes in two forms with different outcomes. In the first, the input alone is larger than the model's context window; every model rejects this with a 400 `invalid_request_error` reading "prompt is too long". In the second, the input fits, but input tokens plus `max_tokens` exceed the window. Claude 4.5 models and newer accept that request and stop with `model_context_window_exceeded` if generation reaches the limit. Earlier models return a validation error by default, unless the `model-context-window-exceeded-2025-08-26` beta header is sent.